**Default model IDs that Claude Code sends to a gateway**

The model ID in a Claude Code request takes a different default form depending on the API format used with an LLM gateway. In the Amazon Bedrock format or the format of Google Cloud's Agent Platform, Claude Code sends the provider's form of the ID, for example `us.anthropic.claude-opus-4-8` on Amazon Bedrock. In the Anthropic Messages format, selected by `ANTHROPIC_BASE_URL`, it sends Anthropic IDs, for example `claude-opus-4-8`.